PwC's Claude Code training brought 400 of the firm's leaders and consultants into a single session that lasted about an hour. Anthropic's customer Q&A with PwC partner Ussama Baggili reports that the session had participants building apps in under an hour. The Q&A takes its title from the event: "How PwC trained 400 consultants on Claude Code in a single session."